# How to Fetch Raw Reads When ENA Downloads Fail in the nextflow-development Skill

The bio-research plugin in the anthropics/knowledge-work-plugins repository includes a nextflow-development skill whose GEO/SRA data acquisition workflow downloads raw sequencing data from NCBI GEO/SRA and prepares it for nf-core pipelines. Its script, `sra_geo_fetch.py`, normally downloads FASTQ files from ENA, which the skill's reference describes as faster than SRA. These steps cover setup and the fallback route.

**1. Confirm the prerequisites.** The workflow needs Python 3.8+ and network access to both NCBI and ENA. Two Python libraries are optional: `requests`, which is recommended, and `pyyaml`, which is used for genome config. One command installs both:

```bash
pip install requests pyyaml
```

**2. Try the normal download.** Existing files are skipped, so an interrupted download resumes when the command is run again.

```bash
python scripts/sra_geo_fetch.py download <GEO_ID> -o <OUTPUT_DIR>
```

**3. Build an SRA tools environment if ENA fails.** In that case the data may need to come directly from SRA. The `sra-tools` package is installed from the bioconda channel into a conda environment named `sra_tools`:

```bash
conda create -n sra_tools -c bioconda sra-tools
```

**4. Download the run with two commands.** The order is `prefetch` first and `fasterq-dump` second, both executed inside the new environment with `conda run`. The reference's example uses run SRR6357070 and points the output at `./fastq`:

```bash
conda run -n sra_tools prefetch SRR6357070
conda run -n sra_tools fasterq-dump SRR6357070 -O ./fastq
```